**Q: Comparing Claude Haiku 4.5 and Claude Sonnet 5.5 for a ticket-triage agent on Claude Managed Agents. Do they reason the same way there, or does the model choice matter?**

The model choice decides which kind of thinking the agent gets. Managed Agents uses adaptive thinking as its rule, so with Claude Sonnet 5.5, Claude determines whether to think and how much.

Claude 4.5 models are handled differently. An agent on Claude Haiku 4.5 uses extended thinking, in which Claude thinks against a token budget. On the Messages API, that mode is `"enabled"` (now deprecated) and you supply `budget_tokens`. In Managed Agents the budget is fixed, and you can't raise or lower it.

Neither mode is something you select directly, since Managed Agents sets the thinking configuration and an agent has no `thinking` field.